An operations lead at a software company watches engineers speed up with coding agents while her non-technical colleagues get none of the benefit. She wants to know how another company brought such staff along.

Ramp built an internal tool called Glass for this. In Anthropic's "Office Hours with Boris Cherny" interview titled "Building for the model that doesn't exist yet," Ramp Staff Software Engineer Austin Ray called Glass "the home base for our non-technical folks," the place where they interact with the coding agent on a daily basis. Ray said Ramp has believed since the beginning that everybody should have access to this power. He added that "you got to meet people where they are": non-technical staff don't want to look at code, technical detail won't help them go faster, and some things need to be set up ahead of time.